**Q: I'm new to administering Claude Enterprise. We already enabled HIPAA for the organization, but people keep mentioning "the HIPAA configuration." Isn't that what we did?**

They are two separate steps. Enabling HIPAA means the Primary Owner activates HIPAA compliance in organization settings under "Data and privacy" and accepts Anthropic's Business Associate Agreement (BAA). "The HIPAA configuration" is something else: a configuration that the Primary Owner applies to Claude Code (local mode) and Cowork (local mode). In an organization that has enabled HIPAA without applying that configuration, Cowork is not covered. Claude Code in the terminal and in the Code tab of Claude Desktop is then covered only through zero data retention (ZDR) for Claude Code, which is available to qualified accounts only.